**Enable for your organization** is the toggle that controls whether Claude Cowork is available at all in a Team or Enterprise organization. It sits under **Cowork** in Organization settings > Cowork (claude.ai/admin-settings/cowork), and an Owner or Primary Owner operates it. Turning it off disables Cowork for all users in the organization. Whether sessions can run in the cloud is governed by a separate control.